After each Claude worker hands in its conclusions about a parking-garage billing module, the developer's loop sends one more request just to close the conversation. Across many workers, those extra calls add up.

Claude Platform's orchestration mode example (Python) skips that call. Its subagents finish through a custom tool, `report_findings`, whose input is the result:

```python
case "report_findings":
    report = json.dumps(block.input, indent=2)
    output, is_error = "Findings recorded.", False
```

The loop does not exit mid-response. It handles the remaining `tool_use` blocks in that response and then decides:

```python
if report is not None:
    return report
messages.append({"role": "user", "content": tool_results})
```

With a report in hand, the function returns the JSON string and makes no further API request. Without one, every `tool_result` block, each carrying `tool_use_id`, `content` and `is_error`, travels back in a single user message.